**Q: Designing storage for a Claude API agent. What exactly should I save so replayed conversations keep their thinking?**

Save the `messages` array exactly as you sent it and the assistant content exactly as you received it. Models with preserved thinking, such as Claude Fable 5.2 and Claude Haiku 5.5, record the preceding conversation in each `thinking` block's `signature`, and the API requires a match when the transcript comes back.

Two spots deserve care. Store `tool_use.input` as the API produced it. If your executor wants paths resolved or values coerced, keep a normalized copy for running the tool, but echo the original in later requests. Store text blocks untrimmed as well. A mismatch loses the reasoning after the changed point or fails the request.